A genealogy hobbyist is building an agent that turns scanned family letters into timelines. She assumed each run would describe its own machine from scratch, so she started writing setup code to send with every job.

Claude Managed Agents separates that setup from the run. An environment is a reusable configuration template from which containers are spun up in Anthropic's infrastructure. A session must point to one, because creating a session requires an `environment_id`. She defines the template once with the TypeScript SDK, which adds the `managed-agents-2026-04-01` beta automatically:

```ts
const env = await client.beta.environments.create({
  name: "my_env",
  config: {
    type: "cloud",
    networking: { type: "limited", allow_package_managers: true, allow_mcp_servers: true },
  },
});
```

From then on, each new batch of letters gets its own session, and every one of those sessions names this same environment through `environment_id`.